A code-migration agent works inside a sandbox for one client company, and its jobs outlast the token it was given at launch. The developer needs a way to get fresh tokens in while the agent keeps running.

In Linked billing, part of the Claude Platform OAuth beta, the client company has its own OAuth access token that can bill only that company, and refreshing produces a new one. Delivery has two halves. Your back end sends each new access token into the sandbox over a channel that you build yourself. Code in the sandbox receives it, runs as the agent's user, and writes the token into a `credentials` directory with mode `0700`. In Python, with `config_dir` as a `Path`:

```python
credentials_dir = config_dir / "credentials"
credentials_dir.mkdir(mode=0o700, parents=True, exist_ok=True)
```

The token file inside that directory is written new with mode `0600` and renamed over the old one.